Removing the traces of a trial with the Claude Cookbook scheduled repository reviewer takes two deletions once its Python companion script has run. The Claude Agent SDK saved transcripts of the sessions, and those go away with the matching project folder under `~/.claude/projects/` (or under `projects/` in `CLAUDE_CONFIG_DIR` when that variable is set). The script also left a session file in its service directory, the directory it runs from, and that file is called `.last_review_session`.